Terminal setup precedes the restart of a self-hosted Claude Managed Agents stack on Docker Compose after a full disk, and it has three parts. Unset the Anthropic variables, or Compose passes their values to your server, which uses them for model calls. If you use extra Compose files, list every file in `COMPOSE_FILE`, including `docker-compose.yml` and any `docker-compose.override.yml`. If the project name is custom, export it as `COMPOSE_PROJECT_NAME`. The first two parts look like this, with an example file list:

```bash
unset ANTHROPIC_BASE_URL ANTHROPIC_API_KEY ANTHROPIC_AUTH_TOKEN
export COMPOSE_FILE=docker-compose.yml:docker-compose.egress.yml
```